**Decision guide: does the template fit this trial, and which phase is it?**

FDA-Clinical-Protocol-Template.md, an asset of the clinical-trial-protocol skill in Anthropic's anthropics/healthcare repository, is a suggested format for Phase 2 and 3 trials funded by the National Institutes of Health (NIH) under an FDA Investigational New Drug (IND) or Investigational Device Exemption (IDE) application. Its preface adds that others developing Phase 2 and 3 IND/IDE trials may also find it useful. A footnote quotes 21 CFR 312.21 to describe the two phases for drugs.

*The description of Phase 2 fits when:*
- the study is controlled and evaluates the drug's effectiveness for a particular indication in patients with the disease or condition under study;
- it aims to determine common short-term side effects and risks;
- it is of the typical kind, meaning well controlled, closely monitored and relatively small, usually no more than several hundred subjects.

*The description of Phase 3 fits when:*
- preliminary evidence suggesting effectiveness has already been obtained;
- the trial is expanded, whether controlled or uncontrolled;
- it gathers the further effectiveness and safety information needed to evaluate the overall benefit-risk relationship and to give an adequate basis for physician labeling;
- enrollment is in the usual range of several hundred to several thousand subjects.

Either way, the template asks that all of its parts be kept in order, with any that do not apply marked as not applicable. That includes the closing ones: 10.1.12 Conflict of Interest Policy, 10.2 Additional Considerations, 10.3 Abbreviations, 10.4 Protocol Amendment History and 11 References. The skill's README warns that a generated protocol is preliminary and is not an official FDA or IRB determination or approval.